**I've got AWS credentials exported in my shell. How do I actually authenticate a curl request to pull a memory from Bedrock?**

The documented call to the Claude API's Retrieve a Memory endpoint on Amazon Bedrock signs the request with AWS SigV4:

```bash
curl https://bedrock.$AWS_REGION.amazonaws.com/anthropic/v1/memory_stores/$MEMORY_STORE_ID/memories/$MEMORY_ID \
    -H 'anthropic-version: 2026-10-21' \
    -H 'anthropic-beta: managed-agents-2026-04-01' \
    --aws-sigv4 "aws:amz:$AWS_REGION:bedrock" \
    --user "$AWS_ACCESS_KEY_ID:$AWS_SECRET_ACCESS_KEY" \
    -H "x-amz-security-token: $AWS_SESSION_TOKEN"
```

The `--aws-sigv4` option names your region and the `bedrock` service, `--user` supplies the access key ID and secret access key, and the `x-amz-security-token` header carries the session token. Set `MEMORY_STORE_ID` to the store's ID (`memstore_...`) and `MEMORY_ID` to the memory's ID (`mem_...`).